The test command ran, the clients are back, and the operator of a fishing-charter booking service is ready to call the rollback finished. The next day, a captain mentions that the dawn tide summary, which the operator had paused, never arrived.

A restore of self-hosted Claude Managed Agents has three tasks left after the test session passes. First, check when it's safe to turn idle cleanup back on, since it was turned off for the restore. Second, if you paused scheduled deployments, ask their creators to unpause the ones that they still want. The tide summary belongs here.

Third, if the restored deployment uses the Files API, list the files whose contents are gone. Run `cma-server files audit` the way the documentation in the new release's archive shows. Deployments that don't use the Files API skip this task.